The team behind a coding agent on Claude Sonnet 5.5 has found several places where its harness rewrites history: a re-rendered system prompt, trimmed old tool results, and a reminder injected and then stripped. Their notes are a loose bullet list, and nobody knows which item to fix first.

On the Claude API, preserved thinking binds each `thinking` block to the conversation before it, so each such edit breaks later reasoning. A preserved-thinking migration report puts the causes in one table, captioned "ranked by reasoning lost", with these columns:

```
Pattern | Site (file:line) | Traffic class | Deliberate? | Conversations affected | First-break turn | Reasoning lost (turns)
```

Each row points to a line of code and says whether the edit was intended. The cause that costs the most turns of reasoning sits at the top.